**Doesn't the Attention part of the `/legal-hold --status` report only list overdue refreshes?**

No, overdue refreshes are one of four categories. In the litigation-legal plugin from Anthropic's claude-for-legal repository, the "Attention" section of the hold status report covers:

- **Refresh overdue:** matters whose `next_refresh` date, the scheduled reaffirmation of the hold, is earlier than today.
- **Refresh due within 30 days:** holds coming up for reaffirmation soon.
- **Matters active without hold issued:** listed with high and critical risk matters first.
- **Matters closed with hold still active:** holds to consider for release.

The last two categories concern holds that are missing or have outlasted their matter, so the section points at both ends of a hold's life as well as the refresh schedule.